**Q: Claude Code `/loop`: when should I use it?**

Use `/loop` for quick polling while you have a Claude Code session open. Polling here means checking on something repeatedly. The command runs in the current CLI session, and that's what separates it from the other three ways of running recurring tasks.

When the job should run somewhere other than your open session, pick one of those instead. Cloud scheduled tasks keep running when your computer is off, desktop scheduled tasks run on your machine via the desktop app with access to local files, and GitHub Actions runs in your CI pipeline.